**Is responding to a Safety Case like leaving a comment?**

*I figured reviewers on Claude Platform on AWS could respond as a note and leave the case open. I also assumed the respond permission shows them the flagged conversation. True?*

Neither assumption holds. Safety Cases are how your team reviews messages that automated safety monitoring flagged, and submitting a response closes the case. The IAM action for that is `RespondToAccountComplianceReviewCase` (`POST /v1/compliance/review/cases/{id}/respond`).

Message content is a separate grant. `RevealAccountComplianceReviewItem` (`GET /v1/compliance/review/items/{id}`) is the sole Safety Cases action that lets a principal read the prompts and responses of flagged messages. A reviewer who both reads content and responds needs both actions.